`media_type` in Python and `mediaType` in TypeScript are the two spellings of the image type field on `BetaScreenshotResult`, the value that a driver's `screenshot` member returns in Claude's beta browser toolset. Anthropic's example driver sets the field to `"image/png"` and fills `data` with base64-encoded PNG content. In this Python SDK code, `self.backend` is your own wrapper around a browser automation library.

```python
data = self.backend.png_base64(input.tab_id)
return BetaScreenshotResult(data=data, media_type="image/png")
```